**What can be learned about a project document from its metadata**

Eight pieces of information describe a project document in the Claude API's compliance metadata. The document's identifier is in `id` and its project is in `claude_project_id`. Creation time sits in `created_at`, the file's name in `filename`, and the creator in `user`. The content is characterized by a hash in `md5`, a MIME type in `mime_type` and a byte count in `size_bytes`. All eight come from Get project document metadata, at `GET /v1/compliance/apps/projects/documents/{document_id}/metadata`.